A new business development rep has been assigned several groups of accounts in Common Room. She asks her enablement coach whether Claude can see which groups are hers, or whether she has to list them each time.

Claude can get them from the `Me` object, Common Room's record of the currently authenticated user. Besides the profile, `Me` returns the user's segments: a list of every segment that belongs to that person, each given with its name and its segment ID. According to the `Me` context guide in the partner-built Common Room plugin, this list corresponds to the "My Segments" tab in the Common Room product. The rep can therefore open that tab to see what the list matches. The plugin tells Claude to use those segments as the default filter for research, prospecting and briefings.